After an upgrade to Claude Fable 5.2, a recipe chat app begins failing whenever a user corrects a typo in a message from several turns back. The log shows a 400 status and this text:

```
The block is bound to a different conversation
```

The message comes from the Claude API's prefix check, which tests whether anything before a thinking block has changed since the model wrote that block. On Claude Fable 5.2 and Claude Mythos 5.2, editing an earlier turn invalidates the thinking blocks that follow it, and a request that fails the check is rejected with a 400 error.

In this app, the typo fix rewrites an old message while later thinking blocks are still being sent. The developer can avoid the failure by leaving earlier messages alone and appending the user's correction to `messages` as a new turn.